To fetch the binary content of a file that the assistant produced with a tool during a Claude chat, use the HTTP method GET against `https://api.anthropic.com`. The path starts with `/v1/compliance/apps/chats/generated-files/`, continues with the generated file's id, and ends in `/content`. Written as a template, this Compliance API path is `/v1/compliance/apps/chats/generated-files/{claude_gen_file_id}/content`, the endpoint called "Download a Claude-generated file".